The pub-quiz generator that a developer maintains runs on `claude-haiku-4-5-20251001`, and he is also comparing Fable and Mythos models. Every example he has seen of schema-shaped replies names an Opus model, so he kept a hand-rolled JSON repair function for the others.

Structured outputs with a raw JSON schema, which make Claude's response follow a plain schema passed in `output_config.format`, reach beyond Opus and Sonnet. Three more families have supported models:

- Haiku: `claude-haiku-5-5` and `claude-haiku-4-5-20251001`
- Fable: `claude-fable-5-2`, `claude-fable-5-1` and `claude-fable-5`
- Mythos: `claude-mythos-5-2`, `claude-mythos-5-1`, `claude-mythos-5` and `claude-mythos-preview`

His current Haiku model is on the list, so he can send the quiz-question schema with `"type": "json_schema"` right away. The usual preparation applies: `additionalProperties` set to `false` on every object, and unsupported features removed, since they return a 400 error.